**Q: Bedrock is listed for Managed Agents, so my existing agent code should run there unchanged, shouldn't it?**

Expect changes. Claude Managed Agents is in beta on Amazon Bedrock, but it uses a different SDK client there and has fewer features. Compare what your agent relies on with the Bedrock page before porting: https://platform.claude.com/docs/en/managed-agents/amazon-bedrock.md

Managed Agents is also in beta on the first-party Claude API and on Claude Platform on AWS, the Anthropic-operated platform with same-day parity. The different client and reduced feature set are noted for Bedrock specifically. Google Cloud Vertex AI and Microsoft Foundry do not support Managed Agents at all.